A freelance developer has inherited three small Zoom integrations, and each one names its settings differently. One file calls the client ID one thing, another file calls it something else, and she wants a single naming scheme before she adds a fourth project.

The partner-built Zoom plugin for Claude, kept in the anthropics/knowledge-work-plugins GitHub repository, supplies one. Its Rivet SDK skill includes a reference that defines standardized `.env` keys for Rivet-based Zoom integrations. Every key begins with `RIVET_`, and the keys fall into two groups. Core keys hold credentials and secrets, along with the redirect URI. Port keys set the port for a single-module receiver or for each module in a multi-module setup.

The reference's example file mixes both groups:

```env
RIVET_CLIENT_ID="..."
RIVET_CLIENT_SECRET="..."
RIVET_WEBHOOK_SECRET_TOKEN="..."
RIVET_ACCOUNT_ID="..."
RIVET_REDIRECT_URI="http://YOUR_DEV_HOST:4002"
RIVET_STATE_STORE_SECRET="replace-me"
RIVET_CHATBOT_PORT=4001
RIVET_TEAMCHAT_PORT=4002
```